# Decision Guide: When a Connector Cannot Be Enabled Through the API

A Connector Request in the Claude Platform's beta Connectors API is a request that members wait on until it is approved or denied. It is identified by an embedded `BetaDirectoryConnector`, the connector's listing in the connector directory. The same object identifies a Connector Request Block or the listing a Connector was added from, and it is not a resource of the API. When an HTTP 400 error blocks enabling, the `error_code` decides the next step.

**Is the code `connector_unavailable`?** Deny the Connector Request, so that the members waiting on it get an answer. Both routes are closed, the API and claude.ai. The directory may have stopped listing the connector or may not offer it to this organization, to name two example causes.

**Is the code `connector_previously_removed`?** Hand the matter to an owner. The organization once had this connector enabled and has since removed it, and nobody but an owner working in claude.ai can bring it back. That action approves the request.

**Is the code `connector_requires_setup`?** An owner is needed here too, since the required input can be entered only in claude.ai's settings. Enabling the connector there approves the request. The `setup` field of `BetaConnectorRequiresSetupErrorDetails` tells the owner what is needed:

- `url_choice` means a choice of URL.
- `organization_url` means an organization-specific URL.
- `oauth_client` means the organization's own OAuth client.
- `install_settings` means a choice of sign-in method or other install settings.
- `publisher_confirmation` means an owner's confirmation of the connector's unverified publisher.
- `owner_account` means a signed-in owner's account.

More values may be added. Whatever the value, an owner must enable the connector in claude.ai.